Before announcing a new Claude Code shortcut to his team, a QA analyst named Rutger wants to know it works. The file looks right on screen, but it takes input, runs a shell command and pulls in a file, and he hasn't tried any of that yet.

The command-development skill in Anthropic's plugin-dev toolkit makes testing the fourth step of its slash command workflow and lists four checks. Rutger first invokes the command with `/command-name`, substituting the real name. He then verifies that arguments work, meaning placeholders such as `$1`, `$2` or `$ARGUMENTS`. Next he checks bash execution, the lines written like `` !`git status` `` that run a command and include its output. Finally he tests file references, written `@path/to/file`, which include a file's contents. The last three checks match the three dynamic features his command uses.